An administrator resumes an agent that risk detection paused, the next check runs, and the agent is paused once more. On a self-hosted Claude Managed Agents server, this sequence has a known explanation: the agent continues to match the automatic pause rule, so a later check is able to apply it again. The rule to review is the one in "Pause agents automatically".